One matter's files stay off limits to work on another matter unless `Cross-matter context` is `on`. With matter workspaces enabled, outputs go to `~/.claude/plugins/config/claude-for-legal/product-legal/matters/<matter-slug>/` and the active matter's `matter.md` supplies context and overrides. If no matter is active, the user is asked to say `practice-level` or run `/product-legal:matter-workspace switch <slug>`. In-house users see none of this by default, because `## Matter workspaces` in the practice-level CLAUDE.md is disabled for them and practice-level context applies. Feature-risk-assessment, in the Product Counsel plugin of Anthropic's `claude-for-legal` repository, follows these rules.